The usage-credits billing confirmation for ultrareview appears once per conversation in Claude Code. Ultrareview is the research preview cloud code review run with `/code-review ultra`, and its paid runs bill as usage credits. After you confirm, Claude Code doesn't repeat the billing confirmation in that same conversation. A new conversation, such as one started with `/clear`, resets this, and the confirmation is shown again for the next paid review.